**Q: Surely user profile rules go by product? Ours mostly counts as non-promptable and already has a shared EFS profile, so the new promptable part should inherit it.**

The rules go by offering, and one product can contain both kinds. For Enterprise Frontier Safeguards (EFS) on Claude Platform, a shared user profile, one marked as non-promptable that covers many end customers, is an allowance for the non-promptable offering. A promptable offering's traffic must not be sent under it, even when both offerings belong to the same product.

Give the promptable part its own profiles: a single user profile for each end customer (each customer you offer EFS to), or two for an end customer that serves Claude to its own customers. A restriction or ban on a shared user profile affects every end customer it covers.